**Retrieving a Workspace with a gcloud access token**

The command `gcloud auth application-default print-access-token` prints a token that authorizes a Workspace lookup from Google Cloud. Placed after `Bearer` in the `Authorization` header, it accompanies a URL built from the project in `$ANTHROPIC_GOOGLE_CLOUD_PROJECT` and the Workspace ID in `$WORKSPACE_ID`:

```bash
curl https://claude.googleapis.com/v1/projects/$ANTHROPIC_GOOGLE_CLOUD_PROJECT/locations/global/claudeOrganization/invoke/v1/organizations/workspaces/$WORKSPACE_ID \
    -H 'anthropic-version: 2026-10-21' \
    -H "Authorization: Bearer $(gcloud auth application-default print-access-token)"
```

That request is how the Claude API's beta Get Workspace endpoint is called on Google Cloud (Anthropic managed).